**Saving my workspace gave an error that Enterprise Frontier Safeguards needs Anthropic Human Review off. Did half my settings get applied? And why can't I proceed?**

Nothing was applied; a save that ends in this error leaves everything as it was. That also holds for the related message saying Anthropic doesn't offer Human Review of data in your own storage. For Enterprise Frontier Safeguards (EFS, in beta) with a customer-owned Amazon S3 bucket, two conditions have to be met. Anthropic must have approved your organization to turn off Anthropic Human Review, and your organization's own policy can't require Anthropic Human Review. Check both before you try the save again in the Claude Console.